**A validation rule quarantines good records**

A veterinary clinic network's data pipeline assumes that anyone who made connector calls used at least one connector. For late November 2026, it rejects many user records that show calls alongside zero different connectors. The clinics run Cowork sessions in the cloud, in Anthropic-managed environments rather than on staff machines.

The records reflect a known limitation of the Claude Enterprise Analytics API. For dates before December 14, 2026, three numbers leave out most connector use in cloud sessions:

- `distinct_connectors_used_count` in user activity, in both `cowork_metrics` and `chat_cowork_unified_metrics.sessions`
- `distinct_user_count` for each connector in connector usage
- `unclassified_call_count` for each connector in connector usage

A user can therefore have connector calls and zero distinct connectors on the same day. Those dates are not restated, so fetching again won't repair them. The rule should accept such records for dates before December 14, 2026.